A new community manager has inherited a channel where charts appear on a schedule that nobody wrote down. He wants a weekly membership chart, and he'd like to end a daily post about an event that finished last month.

Those scheduled posts are Claude Tag routines, and Claude lists a channel's routines when asked. He writes, "@Claude which routines are set up in this channel?" The list is worth checking before he adds a routine, since a weekly membership post may already be on it. To stop a routine, he names it, telling Claude for example to stop the daily event registrations post.